**Locating the output of bash execution**

Bash code execution in the beta Claude Messages API reports its streams as `stdout` and `stderr`, its exit status as `return_code`, and file identifiers as the `file_id` of each `bash_code_execution_output` entry in a `content` array. Those fields make up a `bash_code_execution_result`. The alternative is a `bash_code_execution_tool_result_error`, so check the inner type first. Either one is the `content` of an outer block that also carries `tool_use_id`, called `bash_code_execution_tool_result`.